The **Default** cloud environment in Claude Code has **Limited** network access with **Allow package managers** checked. Runs of a cloud scheduled task (formerly a routine, in research preview) in this environment reach the default allowlist: package registries, cloud provider APIs, container registries, and common development domains. If the task has to reach your own services directly, or a domain outside that list, edit the environment's network access before running. To use a separate environment, create it first.